A pipeline that must keep 700,000 batch requests (parts of a Message Batch) queued at once exceeds every standard limit of Claude's Message Batches API. To ask for more, contact sales through the Claude Console page at `platform.claude.com/spending/rate-limits`. Users of Claude Platform on AWS or Claude Models on Google Cloud (Anthropic managed) should use **Request higher limits** there if they see it. The highest standard allowance is 500,000 queued batch requests, 4,000 requests per minute and 100,000 batch requests per batch, which are the limits of the Scale tier.